**Why a self-hosted runner quits when its work is done**

A runner process for a Claude Code self-hosted environment does not stay up after its last session ends. Exiting at that point is intended behavior: with no session left to run, the runner stops, and it has to be started again before it can take more work. Self-hosted environments, which run cloud sessions on infrastructure you operate, are a public beta for Team and Enterprise plans. To confirm that an exit had this cause, look in the runner's log for `[runner:exit] account workload drained — exiting`.